While prototyping a homework-grading helper, a developer drafts one cURL request meant to define the assistant and start it working at once. Claude Managed Agents (beta `managed-agents-2026-04-01`) splits that into two ordered steps, because a session needs an agent that already exists. The agent is the definition, holding fields such as `model`, `system` and `tools`. The session is a run that points to the agent.

First she calls `POST /v1/agents`, which responds with an ID such as `agent_abc123`. Then she calls `POST /v1/sessions` with that ID in the body:

```json
{
  "agent": { "type": "agent", "id": "agent_abc123", "version": 1 },
  "environment_id": "env_abc123",
  "async_tools": { "type": "enabled" }
}
```

Her script therefore reads the `id` from the first response before it sends the second request.